**Q: My understanding is that Anthropic's prior authorization skill treats appeal rights as mandatory whenever a request is denied. Is that accurate?**

Yes. The Decision & Notification subskill (Subskill 2) of the Prior Authorization Review skill, in the anthropics/healthcare GitHub repository, calls appeal rights legally required. Its implementation hint for Claude reads "Legally required appeal rights: Always include in denials." The subskill's list of common mistakes makes the same point: "Don't forget appeal rights in denials." Appeal rights information also appears in the final summary displayed for a denied request.

In default mode, the skill recommends only APPROVE or PEND and never recommends DENY, although the user can override the recommendation and select DENY with a stated reason.